Cutting off a credential usually feels like the end of the matter. A developer at a yacht charter agency revoked the token used to set up Claude's link to the booking server, saw nothing alarming in his inbox, and closed the ticket.

On a Claude Enterprise MCP tunnel, neither signal settles it. Anthropic verifies your proxy's server certificate against the tunnel's certificate authority (CA) certificates, and a CA outlives the token that added it. Revoking that token leaves the CA trusted, and the trust continues until an Owner revokes the CA itself. The quiet inbox proves nothing either, because Anthropic sends no email about a CA change. The agency has to watch for any CA it didn't add, which shows on the tunnel's page under **Organization settings > Tunnels**, and involve an Owner if one needs revoking.